**One case in my Claude agent eval fails for every prompt and model I try. Does that just mean it's a really hard task?**

Inspect the environment before concluding that. An eval environment must actually contain what the task requires, including dependencies, fixtures (the prepared data or files a case relies on) and reachable services. If every variant fails because a package is missing, the case is measuring the environment and tells you nothing about the model.

Distinguish such gaps from deliberate obstacles. You may have removed something on purpose as part of the task, which is a design choice. An accidental omission is a setup defect. For the failing case, list what it needs, confirm each item is present and working, and decide whether any absence was intended.